Finding the new text in a Claude Managed Agents live preview (assistant text streamed during generation) means reading `delta.content.text`, with `delta.index` giving the content position and `event_id` identifying the `agent.message` it belongs to. A parser written for the Messages API looks for `content_block_delta` and needs changes, because here `delta.type` is `content_delta`. This Python snippet pulls the fields from a parsed JSON event:

```python
if event["type"] == "event_delta":
    key = (event["event_id"], event["delta"]["index"])
    fragment = event["delta"]["content"]["text"]
```

The event that delivers these fragments is `event_delta`.